**Connecting Claude Desktop 3P to a gateway**

Who handles the sign-in decides how a gateway is entered in the Enterprise Admin Console. Both kinds of gateway take **Interactive sign-in** as the recommended credential kind. Some gateways, a Claude apps gateway among them, run sign-in themselves and need no identity provider details. Where your identity provider signs users in to an LLM gateway, each request from Claude Desktop carries the user's token, which the gateway validates. Only that second case has an issuer URL and client ID entered, and they go in **Gateway SSO IdP (OIDC)**.